A general counsel receives a privacy triage memo from a junior colleague and needs to tell whether it reflects the company's own positions or just stock assumptions.

If the memo came from provisional mode of the use-case-triage skill, part of the privacy-legal plugin in Anthropic's claude-for-legal repository, it carries labels. Provisional mode runs on generic defaults instead of a configured profile, so the skill tells Claude to tag the reviewer note and every finding block with `[PROVISIONAL]`. It also tells Claude to append this closing note:

> "That was a generic run against default assumptions. Run `/privacy-legal:cold-start-interview` to get output calibrated to YOUR practice — your regulatory footprint, your privacy policy commitments, your risk appetite. 2 minutes."

Seeing those tags, the general counsel can have the colleague run `/privacy-legal:cold-start-interview`, the 2-minute setup interview, and triage again.